**Q: A tool call is waiting for approval. If my user types "yes, go ahead" and I forward it as a message, that approves the call, right?**

No. In a Claude Managed Agents session with async tools (beta, header `managed-agents-2026-04-01`), a `user.message` event neither allows nor denies a tool call. A call that waits for your confirmation still needs that confirmation after the message is sent, whatever the text says.

The same limit applies to stopping work. A message doesn't close a call or end a script, with an exception after some stops. The agent can act on a request to end a script, but it might not. When a script has to end, send a `user.interrupt` event, which ends every open script of the threads that it reaches.